Golden Hour is one of the themes in the theme-factory skill, which lives in Anthropic's anthropics/skills repository on GitHub. Its definition is the Markdown file `skills/theme-factory/themes/golden-hour.md`. The file describes the theme as "A rich and warm autumnal palette that creates an inviting and sophisticated atmosphere." Skills, in this repository, are folders of instructions, scripts and resources that Claude loads dynamically for specialized tasks.